Organization external storage entries are created with POST /v1/organizations/external_storage and listed with GET on that path. In the Anthropic Go SDK, creation yields an `*anthropic.BetaExternalStorage` and listing yields a `*pagination.PageCursor[anthropic.BetaExternalStorage]`. These are the `New` and `List` methods of the beta service `client.Beta.Organization.ExternalStorage`, which also provides `Get`, `Update`, `Delete` and `Activate`. The example writes `client` for the SDK client and `ctx` for a `context.Context`.

```go
// newParams is an anthropic.BetaOrganizationExternalStorageNewParams
storage, err := client.Beta.Organization.ExternalStorage.New(ctx, newParams)

// listParams is an anthropic.BetaOrganizationExternalStorageListParams
page, err := client.Beta.Organization.ExternalStorage.List(ctx, listParams)
```